A work item in a self-hosted Claude Managed Agents environment (beta) has a secret for its session, and the `ant` CLI poller does not put that secret into an environment variable for you. A script called through `ant beta:worker poll --on-work` gets the session ID and work item ID from the poller, but the variable for the secret is left to you. Forward the secret by setting `ANTHROPIC_WORK_SECRET` yourself.